**Setting organization-wide access to a published skill or plugin in Claude**

After a member has published a skill or plugin, and after approval if the organization requires review, an Owner on a Team or Enterprise plan of Claude decides how everyone gets it. The control sits in the menu at the end of the published copy's row in **Organization settings > Plugins** (the **Inventory** tab if there is a single **Plugins & skills** page). The published copy has no **Member** mark. In that row's menu, the Owner selects **Default access**.